**Q:** I'm scripting a cleanup that strips the advisor from all our Claude Managed Agents agents. A few still use the old `coordinator` multiagent type. Can I send them all `{"type": "multiagent_20261001", "advisor": {"type": "disabled"}}`?

**A:** Only the agents already on `multiagent_20261001` should get that block. For a `coordinator` agent in Managed Agents (beta) it is a change of type, and a change of type replaces the whole block. The `agents` list is dropped, and `subagents` and `workflows` take their defaults, which are on.

Branch your script for the older agents. Send the `multiagent` block again, still of type `coordinator`, with the advisor entry removed from its `agents` list. Where the advisor was the only entry in that list, send `"multiagent": null` instead.